**Format of `managedProjects`**

`managedProjects` holds an array, and each entry describes one project that Claude Desktop on third-party platforms (3P), version 20.10192.0 or later, adds for every user. An entry has four fields: `id`, `name`, `description`, and `instructions`, the last being the instructions that Claude gets in the project's tasks. Update devices before adding the key, as earlier versions don't recognize it.

```json
{
  "managedProjects": [
    {
      "id": "release-notes",
      "name": "Release notes",
      "description": "Draft release notes in the company's format",
      "instructions": "Write one short paragraph for each change, and name the team that made it."
    }
  ]
}
```